Memory and Office agents are two capabilities that admins should treat as governance decisions when scaling Claude Cowork. Memory enables Claude Cowork to retain context across sessions, and the organization should evaluate what level of persistent context fits its data policies. Office agents, also called Claude across apps, lets Claude work across applications; the question to weigh is whether teams' workflows cross application boundaries.